A tech lead at a logistics company has three .NET services pinned to different package versions from early September 2026. She wants to try newer Claude models in each one and needs to know how far to upgrade so the library includes them.

The Anthropic C# SDK added these model IDs in three separate releases:

- `claude-opus-5-5` arrived in version 12.50.0 (2026-09-22).
- `claude-sonnet-5-5` arrived in version 12.51.0 (2026-09-28).
- `claude-haiku-5-5` arrived in version 12.54.0 (2026-10-07).

A model ID is the exact string that names a model in a request. For the service that only needs `claude-opus-5-5`, version 12.50.0 is the first release that includes it. If she prefers one version across all three services, 12.54.0 is the earliest release that came after all three additions.